Portability across Claude platforms depends on how an application uses its stored files. Citing a `file_id` in a Messages API request is supported on Microsoft Foundry (hosted on Anthropic), Claude Models on Google Cloud (Anthropic managed), Claude Platform on AWS, and the Claude API alike. Mounting uploads in a Managed Agents sandbox, or citing them in a `user.message` event, is listed for the last three of those and not for Microsoft Foundry. Both patterns draw on the same feature, the Files API, which issues the `file_id` at upload.